**I figured `is_virtual` only shows up for Slack channels that my API calls create. Why did I get it on one where a coworker added Claude by hand?**

How the channel was set up isn't the test. A Claude Tag `ccr_agent_updated` event in the Activity Feed can list `is_virtual` in `updated_fields` for a channel that had no settings when it was set up, for example by Claude's first use, by a person adding Claude, or by the API. It indicates that nobody had stored a setting or attached a Bundle there before your API request.

Workspaces get it too, when Claude was never used in them, unless connecting the workspace's Enterprise Grid set it up. The Claude Tag API is a Claude Enterprise-only beta.